**Q: My script expects an expiry on every cloud credential the Claude Code agent proxy obtains, but some Compliance API events have none. Does that mean those credentials never expire?**

An unset value tells you something different: the cloud provider did not return a lifetime. On a `ccr_agent_proxy_anthropic_oidc_token_exchanged` activity from `GET /v1/compliance/activities`, which records the proxy exchanging a minted identity token for cloud credentials, `credentials_expire_at` is a date-time saying when those credentials expire. The field is optional and nullable.

When the provider gave no lifetime, the proxy used the credentials for the single request that triggered the exchange and did not cache them. Have your script treat an unset `credentials_expire_at` as that single-request case instead of as an error.